A snapshot test for a ferry-timetable assistant stores yesterday's Claude token total, then fails a few hours later because the same query returns a larger number. The range included a period whose data was still arriving.

The beta Usage and Cost Analytics API (`GET /v1/organizations/analytics/usage` and `/cost`) isn't instantaneous. Data typically lands within 4 hours, and the delay can reach 24 hours. Each response carries `data_refreshed_at`, the point at which complete data ends.

For results that hold steady, the developer first makes a request and records its `data_refreshed_at`, then sets `ending_at` on later queries at or before that recorded value. On `/cost`, closed months can still be revised, so a stored dollar figure is not final, and the invoice is the place to find billed amounts.